An oversized file can pass on claude.ai with no check and no refusal if shadow mode applies, if the upload is outside the rollout percentage, or if **Allow with no check** is in use. Otherwise the default is refusal. In neither outcome does the AI security server get a file frame, the request describing the upload. This is how the organization's size limit works in Inference hooks file checks (beta, Claude Enterprise), and Anthropic applies it before reading the file's sensitivity labels.